**Q: A few of my WebFetch results have an extra `artifactRead` object and most don't. I'm new to the TypeScript Agent SDK and worried that I'm supposed to handle it somehow. Am I?**

No, your application code doesn't need to act on it. The `artifactRead` field of `WebFetchOutput`, the result type of the `WebFetch` tool, is Claude Code's own record of an artifact read.

It is present only when Claude fetched an artifact that the session can publish to, which explains why most of your results lack it. Claude Code reads the record back when a session resumes, so that a later publish builds on the right version of the artifact.